Ninety seconds is the default threshold for the streaming idle watchdog in Claude Code. Users who need a different value have been able to configure it since version 2.1.84, which added an environment variable for the purpose. The name of that variable, listed among the additions in the Claude Code changelog for 2.1.84, is `CLAUDE_STREAM_IDLE_TIMEOUT_MS`.